Input token counts for a game-modding helper climb faster than the visible chat can explain. The helper runs on Claude Fable 5 with thinking and file-reading tools, and its author had assumed that old reasoning disappears once a file lookup is answered.

Claude Fable 5 keeps previous thinking blocks by default. So do Claude Fable 5.1 and 5.2, Claude Opus 4.5 and later Opus models, Claude Sonnet 4.6 and later Sonnet models, Claude Haiku 5.5, and Claude Mythos 5.2, 5.1, 5 and Preview. On these models, the thinking block from a finished tool use cycle stays in context after the next `user` turn begins. It counts toward the context window and is billed as input tokens on later requests.

To remove it, the author uses thinking block clearing, a context editing strategy on the Claude API that manages thinking blocks from earlier turns.